Requests reach a hotel chain's booking team from three directions: a front-desk manager has an idea, a support agent files a ticket, and a monitoring alert surfaces an incident overnight. The team lead wonders whether each needs its own intake process. According to Anthropic's AI-native SDLC playbook, a guide to rebuilding the software development lifecycle around agentic AI, all three routes can produce the same artifact. That artifact is `intent.md`, the markdown proto-spec that kicks off development. A person's idea, a filed ticket, or an incident surfaced via an alert can each be its starting point. The check before commit is also shared. Whether the intent originates from an event trigger or from an agent, the product owner reviews the agent-written `intent.md` and corrects it before it is committed.